Computer use is the Claude feature that operates apps on a user's computer directly by clicking, typing, and navigating the screen. It works only while Claude Desktop is open. Pro, Max, and Ultra plans have it. On Team and Enterprise plans it is rolling out to organizations gradually in beta, and it works once an owner turns it on. Claude's default of asking before permanently deleting files in connected folders doesn't cover computer use.